**Self-check quiz: managing Claude telemetry destinations on three platforms**

A telemetry destination is the OTLP endpoint, with its authentication, to which the Claude API sends OpenTelemetry spans. You can add one through the Admin API. Answer each question before reading on.

**1. Which credentials add a destination on the Claude API itself?**
Either an admin sign-in to the `ant` CLI, or an `org:admin` token for a service account that has the admin role.

**2. A colleague on Claude Platform on AWS asks for the host name. What do you say?**
`https://aws-external-anthropic.{region}.api.aws`, with requests signed using AWS credentials. The IAM policy determines who can manage destinations.

**3. Can that AWS request name a workspace from another Region?**
No. It can include only the workspaces of your AWS account in the Region that the request goes to.

**4. True or false: on Claude Models on Google Cloud (Anthropic managed), CLI work starts with `ant auth login`.**
False. Google Cloud credentials are used there, with the SDK, the CLI or HTTP requests. Skip `ant auth login`, and clear CLI credentials such as `--profile` and `ANTHROPIC_API_KEY`.

**5. How does the base URL end for a cURL request that manages destinations on that Google Cloud platform?**
With `/claudeOrganization/invoke`, the base URL for organization-level routes.

**6. You signed in to `ant` with `--profile` for admin work on the Claude API. What else did that change, and how do you undo it?**
The profile became the active profile. SDK clients and `ant` commands that name no profile now use it, unless `ANTHROPIC_API_KEY` is set. Run `ant profile activate` with the previously active profile, whose name the sign-in printed.